**Shared pages in the knowledge-wiki quickstart**

The knowledge-wiki quickstart in anthropics/claude-quickstarts, whose default models are Claude Haiku 5.5 for the agents that read and Claude Sonnet 5.5 for the lead agent, has its agents write straight onto shared wiki pages. As a result they sometimes overwrite each other. Its README reports that about 5% of the lines filed to the busiest entity page lose content. The authors accept that loss, reasoning that a shared page brings figures from different documents together, where agents can flag disagreements.